### Giving a slow MCP server more time to start

Some Model Context Protocol (MCP) servers hit a timeout in Claude Code before they finish starting up. The remedy is a larger startup limit, expressed as a number of milliseconds and set through the environment. Launching with `MCP_TIMEOUT=120000 claude`, for instance, allows 120 seconds. The variable to increase for this problem is `MCP_TIMEOUT`.